Ravi edits documentary footage and keeps his project folders on his own workstation. A colleague has offered to build him an in-chat browser for choosing clips from the actual disk in that machine.

Anthropic's `build-mcp-app` skill points to an MCPB-packaged MCP app for this case. An MCP app is an MCP server that also serves interactive widgets, and an MCPB bundle packages a local stdio server with its runtime so that users can install it without Node or Python. The widget mechanism is the same as in a remote MCP app, but the server runs locally inside the bundle.

The skill recommends this shape when a widget must drive a local application, for example a file picker that browses the actual local disk or a dialog that controls a desktop app. For packaging mechanics, Ravi's colleague should turn to the `build-mcpb` skill, to which `build-mcp-app` defers.